**Fixing the Fable 5 allowlist error on a Claude apps gateway**

Developers who pick the `fable` alias while signed in to a Claude apps gateway may see messages fail with an error that starts this way:

```text
API Error: 400 model claude-fable-5 is not in the operator's model allowlist
```

The alias points to `claude-fable-5` for gateway users, and the error means the administrator's model list has no entry with that ID. It occurs when `gateway.yaml` sets `auto_include_builtin_models: false`, which restricts the offered models to those written in the `models` block. Adding a `claude-fable-5` entry to `models` lets the alias work.